**Once a response is finished, its thinking tokens are spent and out of the picture, correct?**

Not quite. On the Claude API, thinking shows up in two places. When generated, it counts as output: `thinking_tokens` is a share of `output_tokens`, so adding the two would count the thinking twice. Afterward, that thinking returns as input on later requests in the conversation, since an agent sends each response back whole.

To separate thinking from the remaining output in the Python SDK, subtract:

```python
if details := response.usage.output_tokens_details:
    other = response.usage.output_tokens - details.thinking_tokens
```

As an example, a turn with 595 output tokens, 99 of them for thinking, produced 496 tokens of other output.